**Q: I've built a multi-step agent and want to score its quality and response time. Is "Introduction to Evals" on Claude Academy the right course?**

Not for that job. "Introduction to Evals" doesn't cover evaluating agents, and it doesn't measure latency, so both of your goals fall outside its scope. Its lessons stick to prompts that run as a single call to the Messages API. The intended learner has a working prompt and no graded eval, where an eval is a test on your own cases that gives you a number to decide from. If you have a prompt like that, one that runs in a single Messages API call and that you have never graded, the course is meant for you.